The default for allowed hostnames in self-hosted Claude Managed Agents is public addresses only: the server connects to an allowed Model Context Protocol (MCP) hostname just at a public address. Being listed in `mcp.allowed_hostnames`, the allowlist in the settings file, doesn't change that. When a listed name resolves only to private addresses, the agent can still be saved, but its MCP tools are missing.